Analysts using a logistics dashboard chat with an agent that runs slow shipment-history lookups. The developer wants the agent to stay useful during a long lookup: answering a follow-up question, or carrying on with another part of the job.

Async tools in Claude Managed Agents (beta) fit this goal. With them turned on, the agent keeps working and can respond to messages while its tool calls are still running. They are enabled by setting `async_tools` to `{"type": "enabled"}` when creating the session, which is the agent instance that holds the conversation history.

The setting has a consequence for the dashboard's own code. Async tools change how the client answers tool calls, so the developer should read the guide "Async tools in Claude Managed Agents" first and review the tool-handling logic against it before enabling the option for analysts.